**Deep links into our native app from a Claude connector: can those go on the allowed list?**

They can, as a custom URI scheme. The allowed link URIs list in a Connectors Directory submission names the targets your server will request through the `ui/open-link` capability, and Claude uses it to suppress the **Open external link** confirmation prompt. Besides HTTPS origins, it accepts a scheme entry written like this:

```
myapp:
```

Only the scheme is matched, so there's no need to list the individual deep links under it. The scheme has to belong to a native app that you own. One platform limit matters for planning: Claude Desktop doesn't open custom-scheme links.